An in-house lawyer at a furniture manufacturer has six supplier contracts on her desk and a written list of the positions her company will and will not accept. She wants to see quickly where each contract strays from that list. Anthropic's Claude for legal teams page (claude.com/solutions/legal) describes a legal artifact for checking contracts against a playbook. Legal artifacts are ready-made templates that a team can edit to make its own, and her list of positions is the playbook. She attaches the playbook and the six contracts. Claude gives each clause one of four marks: standard, fallback, deviation, or missing. The contract's quoted wording appears beside her company's position, so she can compare the two directly. Anything that needs sign-off goes to the right approver.